The storage destination of a customer-owned bucket in Enterprise Frontier Safeguards (EFS, in beta, for Claude) should be deleted after you stop using that bucket, if you are able to delete it. If you can't, talk to your Anthropic account team before you remove Anthropic's access to the bucket. That instruction still applies once everything in the bucket is past the retention period.